**I was under the impression that PaidSync's Google Tag Manager Skills plugin only works if I hook Claude up to my live container. Is that so?**

No, a live connection is only one of two routes. Google Tag Manager Skills by PaidSync.ai can work from a Google Tag Manager container export that you supply, or it can work live through the PaidSync connector bundled with the plugin. That connector connects to mcp.paidsync.ai. You could, for example, run a container audit on an exported copy without touching the live setup. According to PaidSync's listing in the Claude marketplace, the skills ask for your approval before any change is made.